A tracer provider is the OpenTelemetry object that the Anthropic TypeScript SDK (`@anthropic-ai/sdk`) needs in order to produce spans, the records of individual traced operations. One way to register it is globally, through `trace` from `@opentelemetry/api`. Timing matters: the registration has to come before the first call that should be traced.

```typescript
import Anthropic from "@anthropic-ai/sdk";
import { trace } from "@opentelemetry/api";

trace.setGlobalTracerProvider(provider); // provider: a TracerProvider built earlier
const client = new Anthropic();
```